A `tool_addition` block defines a tool by value partway through a conversation in the Anthropic Ruby SDK. It needs the `inline-tools-2026-09-15` beta and goes in a `role: :system` message. Its `definition` accepts the same forms as an entry of `tools:`, and the tool's `tool_use` blocks get `parsed` the same way. The tool runner, the SDK's tool loop helper, never calls such a tool, because it only calls tools passed in `tools:`. Below, `Calculator` and `GetWeather` are your own tool classes.

```ruby
message = client.beta.messages.create(
  model: "claude-sonnet-5-6",
  max_tokens: 1024,
  betas: ["inline-tools-2026-09-15"],
  tools: [GetWeather.new],
  messages: [
    {role: :user, content: "What's 15 * 7?"},
    {role: :system, content: [{type: :tool_addition, tool: {type: :tool_definition, definition: Calculator.new}}]}
  ]
)
```